Priya answers support tickets for a small company whose Windows app joins Zoom meetings for its customers. Three tickets arrive with different failure numbers, 4, 5 and 8, and she needs to know what to ask each customer to double-check.

According to the Zoom plugin's troubleshooting guide for the Zoom Meeting SDK on Windows, code 4 is `MEETING_FAIL_PASSWORD_ERR`. The meeting password was wrong, so that customer should verify the password. The other two codes share one remedy. Code 5, `MEETING_FAIL_SESSION_ERR`, means an invalid meeting session, and code 8, `MEETING_FAIL_MEETING_NOT_EXIST`, means an invalid meeting number. For both, the guide's solution is to verify the meeting number, which should have 10-11 digits. Priya therefore writes one reply about the password and two replies asking for the meeting number to be checked.